**Troubleshooting: do MCP tool definitions work unchanged with Claude on Amazon Bedrock?**

*Applies to:* the Python project in the Claude Academy course "Claude with Amazon Bedrock", which connects Claude to an MCP (Model Context Protocol) server through an MCP client.

*Situation:* The client lists tools correctly, but the definitions that it returns do not look exactly like the tool format that Bedrock requires.

*Cause:* This difference is expected. The MCP spec has its own format for tool schemas, and that format is slightly different from the one Bedrock requires. MCP tool definitions therefore need converting before they go to Claude through Bedrock.

*Resolution:* The course project already contains the conversion and applies it automatically. The `to_bedrock_tools` function in `core/bedrock.py` translates MCP tool definitions into the format Claude understands.

*Checks, in order:*

1. Test the client on its own. The command below runs the harness at the bottom of the client file, which connects to the MCP server and prints the tool names, descriptions and input schemas.

```bash
uv run mcp_client.py
```

2. Test the complete flow by starting the main application.

```bash
uv run main.py
```

Ask "What is the contents of the report.pdf document?" In the expected flow, Claude gets the tool list from the client and chooses the `read_doc_contents` tool. The client runs that tool on the MCP server, and Claude answers after receiving the document contents.